Getting Enterprise Frontier Safeguards (EFS, whose EFS ZDR arrangement is in beta) for a Claude API organization involves a confirmation from the company that the organization doesn't process protected health information (PHI). Anthropic then adds a record of that confirmation. With the record in place, the organization can't turn on HIPAA readiness through the Claude Console or through a negotiated Business Associate Agreement (BAA), and the Console hides its **HIPAA compliance** card. Workloads that process PHI need a separate organization.